Four teaching jobs each have their own agent skill in Claude for Teachers. Writing a new lesson plan falls to `k12-lesson-plan-creation`. Adapting a lesson for different proficiency levels belongs to `k12-lesson-differentiation`. Getting ready to teach an existing lesson is handled by `k12-lesson-prep`, and checking what students understand of a math standard by `k12-check-for-understanding`. These four make up the set of skills in the GitHub repository anthropics/k12-teacher-skills.